Lamar imported a batch of trade-show contacts into HubSpot for his sign-printing shop and asked Claude who to call first. The scores came back almost identical, with only six points between the top and the bottom.

The lead-triage skill in Anthropic's small-business plugin checks whether scores actually separated. Each lead gets a composite score from engagement, company fit, urgency and a recency penalty. If the highest and lowest composite differ by less than 10 points, the CRM has no signal to rank on, and the skill runs its flat-score path from reference/hubspot-scoring.md.

On that path, Claude is told not to present the order as a ranking, to say plainly that the signals are empty, and to order the leads by CRM facts instead. The skill gives its reason: "A false ranking sends the owner to call the wrong person."